**Reference card: identifiers to know before changing a running conversation**

Claude Fable 5.2, Claude Mythos 5.2, Claude Fable 5.1, Claude Mythos 5.1, Opus 5.5+, Sonnet 5.5+ and Claude Haiku 5.5 have preserved thinking. On these models the `signature` of a `thinking` block records the top-level `system` prompt, the set of `tools` and every earlier message, and the Claude API requires a match when the transcript returns. The card maps four common needs to the platform feature and its identifiers.

| Need | Feature | Identifiers | Beta name |
|---|---|---|---|
| New instructions partway through | Mid-conversation system messages | `role: "system"`, `clear_at` | |
| A different set of tools partway through | Mid-conversation tool changes | `tool_addition`, `tool_removal` | `inline-tools-2026-09-15` for defining a tool inside a message |
| Searching for tools | Tool search | `defer_loading` | |
| A shorter context | Server-side compaction and context editing | | `compact-2026-09-04` for on-demand compaction |

Two pairs are easy to confuse. `defer_loading` is a tool search term, whereas `tool_addition` and `tool_removal` come with mid-conversation tool changes. The two beta names also serve separate purposes: one covers tool definitions placed in a message, and the other covers compaction on demand.

The last row depends on who does the shortening. Because the check compares the conversation as the client sent it, the API's own threshold compaction and context editing never count as edits, and on-demand compaction is another shape that the check honours. Compaction performed in the client rewrites earlier turns and breaks the thinking that follows.